Ingrid is building a scheduling tool for a community theater, with twenty features on her list. She wants the agent to keep notes on where things stand, finish one item before starting another, and show that something works before calling it done.

Those three habits match a file in Anthropic's repository anthropics/cwc-long-running-agents. In its Claude Code config, `.claude/CLAUDE.md` sets out three conventions for the agent: a progress-file convention, working one feature at a time, and proof before passing.

The file sits in the same `.claude/` folder as the config's hooks, so it arrives in Ingrid's project when she copies that folder over. Proof before passing also has a counterpart among the hooks: `track-read.sh` and `verify-gate.sh` deny marking a test as passing until evidence has been Read.